An empty list of setting changes on a marketplace record in the Claude Compliance API feed (`GET /v1/compliance/activities`) is expected behavior: it marks an update that altered no recorded setting, a sync being one example. When an admin's update to an organization marketplace does change a recorded setting, the change is described in the optional `updates` array, beside the `marketplace_id`. Both cases are logged under the activity type `marketplace_updated`.